PR Steward is the Claude Code feature that pushes commits to GitHub pull requests to address review feedback, and that attempts to fix failing checks and resolve merge conflicts. A Claude organization pays for this work with usage credits. Turning usage credits off doesn't end the charges: billing for PR Steward continues while they are off. The controls for its spending are its limits, which include a monthly limit in **Organization settings > Usage** and each repository's spend cap and monthly spend limit.